A studio operations lead named Tomás tells designers in person when he raises their Claude allowance, so an automatic email from Anthropic would only repeat him. His studio is on a Claude Enterprise plan with usage credits enabled, which makes the Claude Enterprise Admin API (public beta) available. Its approve endpoint resolves a member's pending request for a higher spend limit, and setting `suppress_notification` to `true` stops Anthropic from emailing the member about the approval:

```bash
curl -X POST "https://api.anthropic.com/v1/organizations/spend_limit_increase_requests/slir_01AbCdEfGhIjKlMnOpQrSt/approve" \
-H "x-api-key: $ANTHROPIC_ADMIN_KEY" \
-H "content-type: application/json" \
-d '{"amount": "75000", "suppress_notification": true}'
```

The `amount` is the new per-user limit, sent as a string in minor units of the currency. Tomás needs an Admin API key with the `write:spend_limits` scope, and he replaces the `slir_` ID with the request he is approving.